**Why a mistyped command no longer runs a similar one**

A misspelled command name in Claude Code used to launch whichever command matched most closely once Enter was pressed, and so did a command not available in that session. From release 2.1.236 on, Claude Code reports these cases and skips the fuzzy match. A prefix or an alias continues to work. The change covers slash commands, those beginning with `/`.